An account of how Datadog built Temper, its constrained framework for producing secure and reusable tools, was given in a recorded talk at Code with Claude in San Francisco. The talk's subject was how Datadog built a universal machine tool for Claude Code. The speaker who shared that account was Sesh Nalla, VP of Engineering.